A refresh token is what Claude Code uses to renew in-app Workforce Identity or Entra ID sign-in configured in the Enterprise Admin Console. If the identity provider returns none, for example because **Omit offline_access** is on, the in-app sign-in ends when its token expires. For a scheduled or CI job in that situation, give the job's computer its own credential. Set it in managed settings that also name the organization, because without the organization's ID the computer ignores the console completely.